**`description`: the one recommended Claude Code skill field**

`description` is a frontmatter field in a Claude Code skill's `SKILL.md` that tells Claude what the skill does, so that Claude knows when to use it. It is recommended but not required. In fact, every frontmatter field is optional, `name` included, and `description` is the only one that carries a recommendation.

```yaml
---
description: API design patterns for this codebase
---
```